**Looking up equities and filings from Claude**

Work with equities or filings in Aiera's financial data maps to four tool names. To find filings there is `find_filings`, and to get a filing there is `get_filing`. On the equity side, `find_equities` is the finding tool and `get_equity_summaries` is the one named for summaries. These four are among the 18 tools of the Aiera plugin, listed in the Claude marketplace.